# Code review: the wrong ID passed to Bedrock memory methods in Go

This change uses the beta Bedrock memory store services of the Anthropic Go SDK (anthropic-sdk-go). A memory store holds memories, and memory versions are versions of those memories.

**Submitted code**

```go
mem, err := client.Beta.Bedrock.MemoryStores.Memories.Get(ctx, memoryStoreID, getParams)
mem, err = client.Beta.Bedrock.MemoryStores.Memories.Update(ctx, memoryStoreID, updateParams)
ver, err := client.Beta.Bedrock.MemoryStores.MemoryVersions.Get(ctx, memoryID, versionParams)
```

**Comment on lines 1 and 2.** The string after `ctx` should be the memory's ID. `Memories.Get` calls `GET /v1/memory_stores/{memory_store_id}/memories/{memory_id}`, and `Memories.Update` sends a POST to that same path. The store ID appears in both URLs, yet the positional argument in both signatures is `memoryID`. Reusing `mem` is fine, because each method returns `(*anthropic.BetaManagedAgentsMemory, error)`. Their parameter types are `anthropic.BetaBedrockMemoryStoreMemoryGetParams` and `anthropic.BetaBedrockMemoryStoreMemoryUpdateParams`.

**Comment on line 3.** `MemoryVersions.Get` expects a `memoryVersionID`. It retrieves one version through `GET /v1/memory_stores/{memory_store_id}/memory_versions/{memory_version_id}`, takes `anthropic.BetaBedrockMemoryStoreMemoryVersionGetParams`, and returns `(*anthropic.BetaManagedAgentsBedrockMemoryVersion, error)`.

**Why the build passed.** All three IDs are plain `string` values, so the Go compiler cannot tell them apart. The rule has to be checked by method:

| Positional ID | Methods |
|---|---|
| `memoryStoreID` | `Memories.New`, `Memories.List`, `MemoryVersions.List` |
| `memoryID` | `Memories.Get`, `Memories.Update`, `Memories.Delete` |
| `memoryVersionID` | `MemoryVersions.Get`, `MemoryVersions.Redact` |

**Requested change**

```go
mem, err := client.Beta.Bedrock.MemoryStores.Memories.Get(ctx, memoryID, getParams)
mem, err = client.Beta.Bedrock.MemoryStores.Memories.Update(ctx, memoryID, updateParams)
ver, err := client.Beta.Bedrock.MemoryStores.MemoryVersions.Get(ctx, memoryVersionID, versionParams)
```